# Pre-Launch Checklist: Claude Fast Mode Fallback on Google Cloud and Microsoft Foundry

Use this list when an application sends Claude fast mode requests through a cloud platform and recovers from refusals on the client. It covers two methods: client-side fallback, in which the SDK's refusal fallback middleware retries on another model, and a retry written in your own code.

**Claude Models on Google Cloud (Google managed)**

- [ ] Requests do not include the `fast-mode-2026-02-01` beta. Fast mode works there without it.
- [ ] The team understands the failure that the beta causes: a standard-speed request that carries it gets a 400 error, and the middleware's retry would send the beta again.

**Microsoft Foundry**

- [ ] Fallback names account for the fact that fast mode has model IDs of its own on this platform.
- [ ] Every fallback points to a deployment of a different model, and that name has no `-fast`.

**If the middleware performs the retry**

- [ ] Each fallback entry has `speed` set to `null`. The value `"standard"` is not the one to use here. A null removes `speed` from the retried request, so the fallback model runs at standard speed.

**If your own code performs the retry**

- [ ] The code deletes `speed` when the retry should run at standard speed.
- [ ] Any retry that keeps `speed` targets a model on which you have fast mode, and it sends whatever beta fast mode needs there.
- [ ] Where a credit token is involved, the retry never adds `speed`. Deleting the field keeps the token valid, and adding it does not.